Someone watching for hiring signals can ask Claude to pull a company's live openings. The alternative is a search across job listings using four criteria: posting date, location, title and company. Both options for working with job postings come from Crustdata: B2B Contacts, Prospecting & Recruiting, a plugin available in the Claude marketplace on claude.com.